The tests for a Spanish flashcard app replay a fake streamed reply, and the developer made up labels such as "chunk" and "done". The tests pass, yet the code misreads real traffic from Claude.

A Claude API stream has six event types, and the fixtures should use them: `message_start`, `content_block_start`, `content_block_delta`, `content_block_stop`, `message_delta` and `message_stop`. The three `message_*` events concern the reply as a whole. The three `content_block_*` events concern one content block, meaning one piece of the reply such as text or a tool call.

To record a real sequence with the Python SDK, pass `stream=True` to `messages.create()`, which returns the raw event iterator:

```python
for event in client.messages.create(
    model="claude-opus-5-6",
    max_tokens=64000,
    messages=[{"role": "user", "content": "Give five example sentences with 'aunque'"}],
    stream=True,
):
    print(event.type)
```

The value printed, `event.type`, is the field that handlers branch on.